Early April was when Anthropic said it would email accepted attendees about their in-person seats, at a point when applications had already closed. The application step existed because space at the events was limited, so a seat in San Francisco, London or Tokyo had to be applied for. This process governed in-person attendance at Code with Claude, Anthropic's developer event series.